A developer at a logistics firm, Tomás, is building an agent that processes shipment files. He wants to set up the place where the agent's tools run and where those files sit, and he wonders whether doing so means hosting the whole agent himself.

It does not. Claude Managed Agents offers self-hosted sandboxes, announced in public beta on May 19, 2026, and they divide the work in two. Tool execution, along with the files it uses, runs in a sandbox the customer controls instead of on Anthropic's infrastructure. The agent loop stays on Anthropic's infrastructure.

For Tomás, the tools that handle the shipment files would run in an environment he configures. Anthropic would continue to run the agent loop, so the part that moves under his control is tool execution and its files.